# Worked Example: A Capped, Labeled Managed Agents Deployment

A team wants an agent to triage support tickets using credentials kept in two vaults, with spending limited to $7.50 per session. They use `POST /v1/deployments`, the beta Claude API endpoint that creates a Managed Agents deployment, meaning an agent configured to run autonomously.

**Converting the cap.** `budget.max_list_cost.amount` is counted in minor currency units, so $7.50 becomes 750 cents and is sent as `"750"`. For comparison, `"2500"` is $25.00 and `"50"` is fifty cents. The value is an integer decimal string of at most 19 characters with no leading zeros; it is not a JSON number, which keeps float rounding out entirely. `currency` takes an uppercase ISO-4217 code. Only `USD` is currently accepted, and the closed set grows only when a new currency is priced.

**Granting credentials.** `vault_ids` lists the vaults whose stored credentials the agent may use in sessions created from this deployment. Two is well under the maximum of 50.

**Labeling.** `description` allows 2048 characters. `metadata` allows 16 string pairs, with keys of up to 64 characters and values of up to 512.

```json
{
  "name": "Ticket triage",
  "description": "Sorts new support tickets by topic.",
  "metadata": {"team": "support", "stage": "pilot"},
  "agent": "AGENT_ID",
  "environment_id": "ENVIRONMENT_ID",
  "initial_events": [
    {
      "type": "user.message",
      "content": [{"type": "text", "text": "Triage the new tickets."}]
    }
  ],
  "vault_ids": ["VAULT_ID_1", "VAULT_ID_2"],
  "budget": {
    "type": "limit",
    "max_list_cost": {"amount": "750", "currency": "USD"}
  }
}
```

The budget is copied onto each session when that session is created. It is measured at list price regardless of any negotiated discount, and the request is rejected if the agent's model has no public list price.